On a projector in a pub, a quiz-night app shows questions as Claude writes them. One evening round four stopped after its sixth question. The developer had built no handling for this, assuming that the client library would quietly try again.

The Claude API Rust SDK doesn't retry a stream after it starts. Once events are flowing from `create_stream(params)`, a failure partway through is handed to the application. In the usual loop, the `?` passes it up to the calling function:

```rust
while let Some(event) = stream.try_next().await? {
    if let Some(text) = event.text_delta() {
        print!("{text}");
    }
}
```

By then six questions are already on screen, so the app's own code has to decide what follows, such as clearing the round and sending a new request. An API error in the middle of a stream is `anthropic::StreamError::Event`, which has a `kind()` method.